**Q: When I return a tool's output, how does the Claude API know which call it answers? By tool name?**

The link is an ID, not the name. Each `tool_use` block, the content block in which Claude asks for a client tool call, has a unique `id`. Copy that value into `tool_use_id` on a `tool_result` block, put the output in `content`, and send the block in a `user` message. For a call whose `id` was `toolu_01A09q90qw90lq917835lq9`, the Messages API message is:

```json
{
  "role": "user",
  "content": [
    {
      "type": "tool_result",
      "tool_use_id": "toolu_01A09q90qw90lq917835lq9",
      "content": "15 degrees"
    }
  ]
}
```

If the response held several `tool_use` blocks, the `user` message needs a `tool_result` for each, every one carrying the `id` of its own call.